**Q: I want Claude Fable 5.1 to check its own work thoroughly but keep my test directory tidy. Are those goals compatible?**

Yes, because Anthropic's scope instruction separates verifying from committing. Claude Fable 5.1 may verify however it likes, including with scratch scripts it throws away. Committed tests are allowed in two cases only: the task asks for them, or the repository already keeps tests for that kind of change. They should be sized like neighboring test files, at roughly one focused test per stated behavior.

```text
Verify your work however you like; scratch scripts and quick checks need not be kept. Commit tests only where the task asks for them or this repository already keeps tests for this kind of change, sized like the neighboring test files — roughly one focused test per stated behavior — and don't turn scratch checks into additional permanent test files.
```